Firewall logs puzzle the developer of a podcast show-notes agent. It runs in a self-hosted environment whose firewall permits only a few hosts, yet the notes cite pages from all over the web, and no matching traffic was logged.

In Claude Managed Agents (beta header `managed-agents-2026-04-01`), `web_search` and `web_fetch` execute on Anthropic's servers rather than inside the sandbox. A self-hosted environment does not limit them, and neither does `unrestricted` networking. The exception is a cloud environment with `limited` networking, which applies its `allowed_hosts` list to both tools.

To narrow the tools here, the developer sets per-tool domain lists on the agent toolset, shown in Python:

```python
{
    "type": "agent_toolset_20260401",
    "configs": [
        {"name": "web_search", "allowed_domains": ["music.example.org"]},
        {"name": "web_fetch", "allowed_domains": ["music.example.org"]},
    ],
}
```

Under `limited` cloud networking, these lists restrict the tools further, on top of `allowed_hosts`.